**Revoke the old CA** waits for a passing tool-call test in a Claude Enterprise MCP tunnel's certificate authority (CA) replacement. An Owner (Owner or Primary Owner) does it under **Certificates** on the tunnel's page, choosing the CA whose fingerprint you recorded at the start. The effect is immediate: any install still using a revoked CA fails its requests, and keeps failing until an Owner adds that CA again or you replace it.